A developer may want Claude to see a system instruction for one turn without paying tokens for it through the rest of a long session, and without deleting it from the history. The Claude Messages API offers this in beta, behind the `mid-conversation-system-clear-at-2026-08-21` header: a `role: "system"` message in `messages` reaches the model for that turn, then sits in the history costing nothing. Such a message is called a turn-scoped system message.